# The two skeptic reviewers compared: dependency-map verification in the Claude Code Migration Kit

After a script produces the dependency map (the graph of which files depend on which), the Claude Code Migration Kit's prompt `prompts/01-dependency-map.md` has two "skeptic reviewers" verify it. They work in parallel, each in its own context, on samples that do not overlap.

| | First reviewer | Second reviewer |
|---|---|---|
| Files checked | 20 | 20 |
| Random half | Drawn from one half of the file list | Drawn from the other half |
| Adversarial half | The largest and most macro-heavy files | Platform-specific variants and generated files |

Generated files are sampled for a particular purpose: to confirm that the script excludes them.

In other respects the reviewers are alike. Both run on the reviewer model named in the migration's Model plan, and letting them inherit the session's default model is a deviation that has to be logged. Both read the code of each sampled file, list its direct in-repo dependencies and return rows backed by file:line evidence. Neither returns a verdict on whether the map is right.

Those rows are then diffed against the map two ways, looking for edges the script missed and for edges it invented. Each mismatch is checked against the line of code in question before anyone touches the script, and only a mismatch confirmed there counts.

The prompt addresses the expense directly: "Two contexts cost double and are the point." It cites the kit's RUN-NOTES, saying that the catches in the dogfood map and inventory came from adversarial review and not from first drafts.